The on-call console at a solar panel installer shows "failed" in red whenever a request returns anything other than success. Last night it gave up on signing a technician out of Claude after a single 503.

The console calls the Claude Enterprise Admin API's beta sign-out endpoint, `POST /v1/organizations/users/{user_id}/sign_out`, which signs a member out everywhere. For this endpoint, the right response to a 503 is to send the same request again, and to keep sending it until the status is 200.

A 400 that carries `cannot_sign_out_primary_owner` is a separate failure that the endpoint can return. The instruction to resend belongs to the 503 case, so the console should branch on the status: loop on 503, move on to the follow-up checks on 200, and show the `cannot_sign_out_primary_owner` error to the operator as its own outcome.